**Control your Mac: a reference entry**

Control your Mac is a plugin in the Claude marketplace, listed at claude.com/marketplace/plugins/control-your-mac. Its listing summarizes the purpose in one line: "Execute AppleScript to automate tasks on macOS."

Three names explain how the plugin is put together. The first is macOS, the operating system on which the automated tasks take place. The second is AppleScript, the scripting language in which the commands are written. The third is `osascript`, the means by which the plugin executes those AppleScript commands. In the listing's words, the plugin "allows you to execute AppleScript commands using `osascript`, enabling automation of tasks on macOS systems."

The name `osascript` also appears under the Tools heading of the marketplace entry, where it is the only item. Control your Mac therefore provides one tool, and that tool carries the same name as the mechanism that runs the AppleScript.

For a starting point, the listing invites people to ask Claude to do things on their Mac. It offers two kinds of request as examples: controlling applications and changing system settings. Both are introduced with the word "like", so they serve as illustrations of what to try, and the stated scope of the plugin is the broader one of automating tasks on macOS.